For an onboarding course, a language-learning company collects good examples of how its engineers work with Claude on their own computers. One fetch of a conversation's text fails, and the script marks the example as lost:

```text
Captured content is temporarily unavailable. Try again shortly.
```

Discarding it is premature. This 503 `overloaded_error` from the Compliance API local session endpoints (local sessions run on users' machines) means that the session's transcript content cannot be returned right now, which is usually transient. The script should retry with exponential backoff and keep its `page` cursor where it is, since the failed request returned no data.

One exception applies to organizations that use customer-managed encryption keys. If the key cannot decrypt the content, the messages endpoint returns the same body for as long as the key is unusable, and backoff alone does not clear it.